**Q: On older models I sent everything full size and shrank it later when context got tight. Still a fine pattern on Claude Fable 5.1?**

That pattern breaks preserved thinking, the Claude API check that ties each thinking block to the exact conversation before it. Shrinking content that has already been sent is a client edit, and the reasoning after it is dropped or the request fails.

Move the sizing to ingestion. Truncate a tool's output, downscale an image and count a document's tokens before the first request that carries the content. From that request on, the client sends it unchanged. A long test log, for instance, is cut to size when the tool returns it, not twenty turns later. Reductions needed afterwards go through server-side context editing or server-side compaction.